An engineering director has five minutes at Monday's staff meeting to summarize the main idea of Anthropic's spring developer conference, and he needs one theme he can repeat accurately.

Anthropic supplied that theme in its May 12, 2026 recap of Code w/ Claude SF 2026, which carries the title "Building on the AI exponential." According to the recap, every session circled the same shift. The first half of the claim is that the distance between an idea and production software is narrowing. The second half concerns teams: those getting the most leverage are, in Anthropic's words, "designing for the AI exponential—not reacting to it." The director should present this as Anthropic's own characterization of its San Francisco conference. He can add that Anthropic said it demonstrated the shift through live coding sessions, customer deep-dives, and hands-on tutorials.